An IT communications specialist has to announce a new schedule for replacing staff laptops and expects to lose most of a week to drafts and edits. A comparable case appears in Anthropic's customer story about Jamf and Claude Enterprise. Melissa Dunham, Senior Director of Information Technology at Jamf, described what happened with Claude when the company changed its hardware refresh cycle policy: "the full communications package was drafted, reviewed, and finalized in about four hours." By her account, that scope would previously have required two to three business days. Dunham also said the output quality was high enough that the review cycle dropped from three rounds to one. The case study uses her example to show that time compression at Jamf applied to routine drafting as well as to bespoke tool-building.